Beta headers on Claude Platform give a developer access to experimental features and new model capabilities before those become part of the standard API. One example is `managed-agents-2026-04-01`, the header for Claude Managed Agents. It is required for permission policies, the beta feature that controls which agent, MCP and custom tool calls can run.